Looking up the newest version again and retrying with its ID is the right response when downloading Anthropic's zero data retention (ZDR) eligibility list fails as not found. When the lookup itself fails that way, check two things: acceptance of the terms, and whether the credential is from the organization that serves your customers. Allow a few minutes for access, then ask your account team if it continues or `data` comes back empty. Companies whose customers apply directly to Anthropic should expect the lookup failure. Both cases are 404 errors on these beta (`platform-efs-attestation-2026-11-05`) Claude API requests.